# Questions and answers: `!status` and muted threads in Claude Tag

**When is `@Claude !status` the right command?**
Send it when Claude has gone quiet and you want to learn whether it is still on the task before following up or restarting the session. It is unavailable in Slack Connect channels, which are shared with another company.

**Will it disturb the work or the other people in the conversation?**
It does neither. Work in progress continues, the check isn't counted as a new request, and the short note Claude returns is visible to you alone.

**What does the note cover?**
Its heading says whether it applies to this thread, this channel, or this DM. Threads and channels are separate in Claude Tag: every thread Claude takes part in has its own session holding that conversation, and some channels also have a channel session, used at the top level outside any thread, including for replies to top-level messages that didn't mention Claude. Below the heading comes the status, such as still working, started 6m ago, and whether the thread is muted.

**Does the note say what Claude is doing?**
No. It leaves out the task and quotes nothing from the conversation.

**What does "muted" mean?**
Someone can run `@Claude !mute` in a thread Claude is part of, and Claude then stops replying in that thread. The mute has no effect on other threads, the channel's top level, routine posts, or service notices. Muting or unmuting takes the same access as messaging Claude there.

**Does `!status` unmute the thread?**
The thread remains muted after a status check. It unmutes with `@Claude !unmute`, or when you @-mention Claude there with a request, which means a new question needs no `!unmute` first.